**Worked example: explaining a month of spending changes with the Claude Compliance API**

A finance lead notices that the organization's spend limit on Claude Platform is not what it was last month and asks an engineer for the history. The engineer starts with the spending types in the compliance activity feed:

```http
GET /v1/compliance/activities?activity_types[]=platform_spend_limit_created&activity_types[]=platform_spend_limit_updated&activity_types[]=platform_spend_limit_deleted&activity_types[]=platform_spend_limit_alert_emails_updated&activity_types[]=platform_prepaid_credits_purchased
```

Suppose the results show one creation, two updates and one purchase. `platform_spend_limit_created` marks an org-level, fixed-dollar limit being set. The two `platform_spend_limit_updated` entries need a closer look, since that type covers a changed amount, a snooze of the limit and the removal of a snooze. No `platform_spend_limit_deleted` entry appears, which is the type that reports an org-level limit being removed. The purchase is `platform_prepaid_credits_purchased`. Had the alert email addresses or role targets changed, `platform_spend_limit_alert_emails_updated` would show it.

The finance lead then asks whether anyone was looking at usage during that time. Two types answer this: `platform_usage_report_messages_viewed` for the messages usage report and `platform_usage_report_claude_code_viewed` for the Claude Code usage report.

The last question is whether a new organization was added. The engineer queries `platform_organization_created`, which records an owner creating a Claude Console organization under the same parent organization.

For every query, the engineer keeps requesting pages until `has_more` is `false`, because a page shorter than `limit` does not signal the end.